A greenhouse manager has two questions about his phone alerts on a Monday morning. He wants to pick a more distinctive sound, and he wants to check whether an alert went out over the weekend.

Both fall within the Vybit Notifications plugin, which integrates Claude with the Vybit notification platform and can trigger push notifications with custom sounds and view notification logs. For sounds, the plugin lists two tools: `sounds_list` and `sound_get`. For logs, it lists four: `logs_list`, `log_get`, `vybit_logs` and `subscription_logs`. A vybit is Vybit's term for a notification endpoint, and the plugin also supports subscribing to public vybits, which are the two concepts named in `vybit_logs` and `subscription_logs`. His sound question belongs with the first pair of tools, and his weekend check belongs with the four log tools.